`IMeetingEncryptionController` is the encryption controller of the Zoom Windows Meeting SDK, and the Zoom plugin's architecture guide in Anthropic's knowledge-work-plugins repository gives two different names for its getter. The guide's code example uses `GetInMeetingEncryptionController()`:

```cpp
IMeetingEncryptionController* encryptionCtrl = meetingService->GetInMeetingEncryptionController();
```

Its numbered controller list, by contrast, names `GetMeetingEncryptionController()` for E2E encryption, without the "In".